**Telling an approval from a withdrawal or a reminder**

A single Claude Compliance API activity type covers several different events in an organization's approval of its parent's Centralized Management setup, so the type alone does not say what happened. The distinguishing values are `approved`, `approval_withdrawn`, `force_included`, `joined`, `reminder_sent` and `unspecified`. One of them is reported in the `action` field of the `parent_organization_centralized_management_organization_updated` activity, returned by `GET /v1/compliance/activities`.

```json
{
  "type": "parent_organization_centralized_management_organization_updated",
  "action": "approval_withdrawn"
}
```